**Tags per project and values per list**

The tags-per-project limit in the Claude Admin API's beta project tags feature is 16, measured on the project as it stands after a request. Tags whose tag key has been archived are included in the 16. A second cap governs tag keys rather than projects: the list of values on one tag key can contain up to 250,000 active values.